The content rule for an Agent Skill is to add only context that Claude doesn't already have, on the default assumption that Claude is already very smart. Each piece of information should face three challenges:

* "Does Claude really need this explanation?"
* "Can I assume Claude has this information?"
* "Does this paragraph justify its token cost?"

A paragraph that fails these questions uses tokens in the shared context window without giving Claude anything new.